Among the open items on the claude-for-manufacturing plugin's Quality Register page, a reader may find a row carrying a pill that reads *blocked* and the reason "no locatable requirement". Such a row is placed alongside the open work, with the pill and reason to distinguish it. According to the quality register record contract in anthropics/claude-plugins-official, the page displays a row this way when its `status` is `blocked`.